**Lecture note: where `await` goes in Claude Files API calls (TypeScript)**

Asynchronous code for the Claude Files API follows three patterns in the TypeScript SDK. The snippets assume `@anthropic-ai/sdk` 0.119.0 or later, `const client = new Anthropic();` and `import fs from "fs";`. No beta header is sent, and the API isn't offered on Amazon Bedrock or Google Vertex AI.

*One await.* Reading a file's metadata is a single awaited call to the method named `retrieveMetadata`:

```typescript
const meta = await client.files.retrieveMetadata("file_011CNha8iCJcU1wXNR6q4V8w");
console.log(meta.filename, meta.size_bytes);
```

The output is the file's name followed by its size in bytes. `client.files.delete` is written the same way, with a plain `await` in front.

*Two awaits before the bytes.* `client.files.download` also starts with a plain `await`, but that first step yields a response object. The content arrives only after `response.arrayBuffer()` is awaited too:

```typescript
const response = await client.files.download("file_011CNha8iCJcU1wXNR6q4V8w");
const content = Buffer.from(await response.arrayBuffer());
await fs.promises.writeFile("output.txt", content);
```

`Buffer.from` turns the body into a Node.js `Buffer`. The third `await` belongs to Node's file system module, which writes the buffer to a path that the caller picks, here `output.txt`.

*A loop.* `client.files.list()` differs from the other three methods. It is read with `for await (const f of client.files.list())`, and the loop body runs once for each file.